# Matter Isolation in the Product Counsel Plugin

A lawyer in private practice works for many clients across many matters, and context from one engagement must not leak into another. The product-legal (Product Counsel) plugin in Anthropic's `anthropics/claude-for-legal` GitHub repository addresses this with the `matter-workspace` skill. A matter workspace keeps one client's or engagement's context separate from every other, and the skill describes itself as "the thin file-management layer that makes that true." Its intended users are multi-client practitioners: solo lawyers, small firms and large firms.

The feature is off by default. In-house users run at practice level only, meaning the plugin works from the practice-level CLAUDE.md, the practice profile stored at `~/.claude/plugins/config/claude-for-legal/product-legal/CLAUDE.md`. Workspaces turn on at cold-start (the plugin's first-run interview) for private-practice users, or when someone edits the `## Matter workspaces` section of that file.

That section also records which matter is in use. Its `Active matter:` line is the single source of truth, and no separate state file exists. The `switch` subcommand edits the line, while the `none` subcommand sets it to `none — practice-level context only`.

Two rules guard the boundary. First, the skill instructs Claude never to read across matters unless `Cross-matter context` is `on` in the practice-level CLAUDE.md. Second, Claude is told to show the user what changed and to confirm before writing.